**Q: Weird one: my very first Zoom API call this morning came back 429. Our limits also don't match the docs, and we ran out of daily quota early. What's going on?**

All three symptoms are listed as common gotchas in the Zoom plugin's rate-limits reference, in Anthropic's knowledge-work-plugins repository.

- **A 429 (Too Many Requests) on the first request of the day** means another app on the account used the quota, as limits are shared across apps.
- **Limits that differ from the documented ones** call for checking the account type: Free, Pro or Business+.
- **A daily limit hit unexpectedly** happens because the Heavy and Resource-Intensive endpoint categories share a quota, so calls in either category count against it.